Did the model see the request at all? An analyst building a match-review assistant for a rugby club asked this after a failure that appeared whenever slow player-tracking statistics came back alongside a coach's comment. She had been looking for a partial reply to salvage.

There is none. The statistics job is an async tool call on the Claude Messages API, answered first with a `tool_result` that has `status: "running"` and finished by a late result. The message `` `tool_result` blocks must come before other content `` belongs to a 400 `invalid_request_error` that the API returns before it calls Claude. Its cause is content, such as text or an image, placed ahead of the late result.

The repair is made in `messages`. She moves the `tool_result` blocks ahead of the coach's comment. If the comment has its own `user` message right before the result, she moves it after the results or drops it.